It is Sunday evening, and an account executive who sells medical office furniture has to tell her manager on Monday how the quarter will land. The `forecast` skill in Anthropic's knowledge-work-plugins sales plugin writes this kind of account: the commit, best-case and pipeline narrative for a forecast call or a 1:1 with a manager. Skills in the plugin run when a request matches them, so she can simply type:

```
Write my forecast for this quarter
```

The skill reads her open opportunities, the deals still in progress, or a pipeline export that she uploads. Besides the commit, best-case and pipeline story, it covers what changed and where the risk is. In version 2.0 of the plugin, this format replaced the earlier best, likely and worst scenarios.